**`MeetingStatus` values in the Zoom Meeting SDK for Windows**

`MeetingStatus` represents the current meeting state in the Zoom Meeting SDK for Windows, and `IMeetingService` returns it from `GetMeetingStatus()`. Eight values appear in the Windows reference of the Zoom plugin in Anthropic's knowledge-work-plugins repository:

- `MEETING_STATUS_IDLE`: no meeting
- `MEETING_STATUS_CONNECTING`: connecting
- `MEETING_STATUS_INMEETING`: in meeting
- `MEETING_STATUS_RECONNECTING`: reconnecting
- `MEETING_STATUS_FAILED`: failed
- `MEETING_STATUS_ENDED`: meeting ended
- `MEETING_STATUS_WAITINGFORHOST`: waiting for host
- `MEETING_STATUS_DISCONNECTING`: disconnecting